**Plugin skills always get the plugin name as a prefix, so after `claude plugin init my-tool` I should type `/my-tool:my-tool`. Correct?**

Not for that skill. Type `/my-tool`. When `claude plugin init my-tool` scaffolds a Claude Code plugin, it puts a root skill at `~/.claude/skills/my-tool/SKILL.md`. That file sits in your personal skills directory, so it's also a personal skill, and you invoke it by its bare name.

The prefix rule you're remembering applies to skills that you add under the `skills/` directory inside the plugin. A skill named `example` there is invoked as `/my-tool:example`. So one scaffolded plugin can give you both forms: `/my-tool` for the root skill and `/my-tool:<skill>` for those under `skills/`.